`/plugin` in Claude Code gained several things to switch off in version 2.1.333 (November 30, 2026). The terminal progress bar, `/radio`, spinner tips and the tab title's busy mark were all turned into built-in plugins, and the progress bar began following the tab's busy status. The spinner and turn-end words were converted too, into a built-in mod that can be turned off in the same place.